A research assistant has already turned on 2-Factor Authentication for her Google account. What she needs now is a separate login that a sample mail program on her laptop can use, and her usual habit is to close a tab and come back for details later.

For Anthropic's Email Agent Demo, the local email client powered by Claude and the Claude Code SDK, that login is a Gmail App Password. She generates it this way:

1. Go to myaccount.google.com/apppasswords.
2. Select "Mail" from the dropdown.
3. Select her device, or choose "Other" and name it "Email Agent".
4. Click "Generate".

The result is a 16-character password. Her habit would hurt her here, because the password is not shown again: she must copy it right away. It then goes into `EMAIL_PASSWORD` in the demo's `.env` file.